**Once Google Calendar is connected, does Claude ask before touching anything? I want the final say on edits.**

For reading, it doesn't ask: by default, Claude reads your calendar without a prompt once the Google Calendar connector is connected. For changes such as adding or deleting an event, whether you're asked depends on your settings, so check three places before you request a change:

* **Permission mode** in the message box, if yours has it. Select **Manual**.
* **Tool permissions** on the Google Calendar entry in your connectors list. Tools that make changes begin at **Needs approval**, and **Always allow** lets Claude use a tool without asking.
* The approval mode of each scheduled task that uses Google Calendar. Every task has its own, so set it to **Manual**.